**"Resolve to canonical form": what does that mean for a memory tool path?**

*First time writing file-handling code, in Python.*

A canonical path is the actual location a path points to once segments like `..` have been worked out. Claude's memory tool sends your handler paths under `/memories`, and one safeguard against traversal is to resolve each path and then verify that the result still lies inside your memory directory. Python's built-in `pathlib.Path.resolve()` does the first step and `relative_to()` does the second:

```python
from pathlib import Path

ROOT = Path("/memories").resolve()

def checked(requested: str) -> Path:
    target = Path(requested).resolve()
    target.relative_to(ROOT)  # raises if target is outside ROOT
    return target
```

`/memories/../../secrets.env` fails this test. Run it on every path in every command, alongside the other path checks.